A Claude Science analysis, which needs the **Claude Science: Research and analysis** set of plugins, begins with a new chat in Claude and an attached data file. The user then selects **Science** in the message box's **+** menu or names Claude Science in the message, and asks about the file:

```text
Use Claude Science to test whether the treated and control groups in this
file differ.
```

For a whole folder, the user opens the Claude desktop app, selects **+** in the message box, and then selects **Add folder**.